Adaptive thinking combined with a per-message `output_config` lets Claude Sonnet 5.5 use a different effort level on each turn. Effort is the amount of tokens the model spends, and the per-message form sets a new level through a `system` message in `messages`. The change preserves the prompt cache and works on supported platforms only. Adaptive thinking, the model's default mode, is needed here: with `thinking: {"type": "between_tools"}`, a per-message change to another level returns a 400 error.